**Playground templates: any for code execution or web search?**

Yes, both. Playground in the Claude Console, which was previously named Workbench, includes templates for features like code execution and web search. Anthropic's changelog entry "Workbench is now Playground" names those two as examples, introduced with the word "like," so they illustrate the kind of feature the templates cover. A developer who wants to see one of these features in action can try it in Playground before writing any code, and every run shows the full SDK request alongside the API response.